The system prompt, CLAUDE.md files and skill descriptions each use context differently in the Claude Agent SDK. The system prompt is a small fixed cost that is present in every request. CLAUDE.md files load at session start via `settingSources`, and their content appears in every request but is prompt-cached. Skill descriptions also load at session start, via setting sources, as short summaries. A skill's full content loads only when that skill is invoked.